Some customers have an application of their own for Enterprise Frontier Safeguards (EFS) that Anthropic approved, in addition to the eligibility mark set by their platform on Claude Platform. That approval survives when the platform takes its mark away. For such a customer, EFS through the platform ends when the traffic is moved. The visible sign is on the user profile, where a value may persist or come back in `programs.efs`, written `Programs.Efs` in Go and C#.